**Before Claude touches my project, I want a backup of the data directory, plus a search through the code. Does that take special file tools?**

Ordinary shell commands through Claude's bash tool handle both. Three file operations are common patterns:

- `tar -czf backup.tar.gz ./data` archives the directory as a backup.
- `find . -name "*.py" | xargs grep "pattern"` searches across Python files.
- `wc -l *.csv && ls -lh *.csv` summarizes CSV files by line count and size.

Your application runs each command that Claude requests, and because it keeps one bash process alive, `backup.tar.gz` is still there for later commands. A broad search can print a lot. Truncate it before returning the `tool_result`, since the Claude API rejects oversized requests and doesn't shorten results.